`external_user_details` and `metadata` treat removal differently when you update a Claude Platform user profile with `POST /v1/user_profiles/{id}`. A value in `external_user_details` can be replaced but not cleared, because `null` gets a `400` from the API. A `metadata` key, by contrast, can be deleted by giving it an empty string as its value. Within `metadata`, a key sent with a new value overwrites the stored one, and keys you omit remain untouched.